# Reference: when six Claude Code behaviors arrived

Run `claude --version` to see the installed version, then compare it with the entries below.

**Available since 2.1.318**

- `CLAUDE_CODE_DISABLE_AGENT_PROGRESS_SUMMARIES` turns off subagent progress summaries, along with the requests that write them, when its value is `1`. It appeared in the release notes only with 2.1.323 on November 12, 2026.

**Added in 2.1.323 (November 12, 2026)**

- Plugins gained a way to state a Claude Code version range, through `engines["claude-code"]` in `plugin.json`. When a plugin is outside its range, Claude Code does not install, update or load it. For installs and updates, the newest plugin version that fits is chosen.
- The VS Code extension began showing a Claude Code trust prompt ahead of the first session in an untrusted folder. Saying no means that the folder's settings and MCP servers are not used.
- Claude Tag's Activity page received a Scope filter on its Network events tab. With it, an admin can download the events of one scope rather than those of the entire organization.
- Code Review admin settings received a Download CSV button. The file gives review costs per repository by month, week or day, and it can cover a single repository, a single GitHub organization or all of them.

**Improved in 2.1.325 (November 13, 2026)**

- The account email check was extended. It also refuses your email as a client's identity in file writes, web fetches, MCP calls and scripts that a command runs.

The first entry is the exception to note, because its availability came before the release that listed it.